A company that wants to learn why its customers sign up for a subscription, keep it or drop it can have Claude set up interviews that an AI moderates. Claude designs the interviews, puts them in front of the company's customers, and then reads both the resulting themes and the underlying transcripts. The Claude marketplace connector that offers this is Perspective AI.